After answering questions about his exchange listing, trading windows and earnings calls, a securities lawyer looks for a command that uses those answers. He finds commands for deals, boards and subsidiaries, but none for listed-company work.

Nothing is broken. According to the cold-start-interview skill in the corporate-legal plugin of Anthropic's claude-for-legal repository, the Public Company skills have not shipped yet. When that module is active, the closing summary says: "Public Company skills are coming in a future release — the practice profile section is ready to populate when they ship."

The practice profile is the plugin's config file, and his answers are written to its `## Public Company` section. Skills for the other modules are available now if those modules are active, including `/corporate-legal:written-consent` for Board & Secretary and `/corporate-legal:entity-compliance` for Entity Management.